**Q: I'm new to reviewing Claude Code mods. How do I tell whether one touches the disk, goes online, or launches programs?**

Run `claude plugin validate` on the plugin's directory and read the `calls:` lines, which list the mods API methods its code uses. `$.fs.read` and `$.fs.write` mean the mod reads or writes files anywhere the user can. `$.http.fetch` means it makes network requests. `$.process.run`, `$.process.spawn`, and `$.process.open` mean it starts programs as the user. When a mod calls `$.process.open`, the `calls:` line also lists `$.process.spawn`, so expect to see both. Mods aren't sandboxed, and a program started with `$.process.run` reaches the network with the user's own access.